# Transition note: legacy Claude artifacts after moving to a Team plan

This note is for people who shared chat artifacts on an individual Claude plan and now work on a Team plan. It concerns legacy artifacts, which are made in a chat and don't use the "Share" that other artifacts have.

**The control is different.** Free, Pro, Max, and Ultra plans show "Publish" on a legacy artifact. Team and Enterprise plans show "Share & copy link."

**Existing public links survive.** If you published a chat artifact before upgrading to Team, its public link keeps working after the upgrade. People who received that link earlier can go on opening it.

**Sharing on Team or Enterprise takes three steps:**

1. Open the chat artifact.
2. Click "Share."
3. Click "Share & copy link."

**The chat's files travel with the link.** Viewers of a shared chat artifact also get access to the attachments and files in the chat where it was made. If you attached several documents while building a chart, colleagues who open the chart can reach those documents. Check for sensitive ones before you share.

**Withdrawing a shared link uses "Unshare."** On Team and Enterprise plans, click "Share" in the upper right corner of the artifact. The Artifact shared modal appears, and clicking "Unshare" there ends the sharing.